**Q: Our script might create two memory stores called "User Preferences" on Bedrock. Will the second one be rejected as a duplicate? Are there other naming rules?**

Duplicate names are allowed. For Managed Agents memory stores (named containers for agent memories) in the Claude API beta on Amazon Bedrock, names don't have to be unique. The unique value is the store's `id`, which begins with `memstore_`.

The rules for `name` are that it must be 1 to 255 characters long and must not contain control characters. An empty name falls below the minimum length.

The name is also more than a label for your team, because the agent is shown it in any session that attaches the store. A descriptive name such as "User Preferences" tells the agent something about what the store is for.